NexCode is T-Mobile's in-house AI development platform. In it, engineers use Claude to turn product requirements and designs into code that follows T-Mobile's standards, along with unit tests that check each piece works as intended. According to Anthropic's December 17, 2026 article, Claude also reviews new code as it is written, in order to catch problems before customers see them.